`rooms.md` is a reference file in the rest-api skill of the partner-built Zoom plugin, which lives in the GitHub repository anthropics/knowledge-work-plugins. The file describes itself as the authoritative endpoint inventory for the Zoom Rooms API, and it mirrors the official Zoom API Hub OpenAPI document for that product area. It records two addresses, the OpenAPI JSON it mirrors and the base URL of the API:

```
OpenAPI JSON: https://developers.zoom.us/api-hub/rooms/methods/endpoints.json
Base URL:     https://api.zoom.us/v2
```